A Google Cloud spend commitment, if you have one, is drawn on by usage of Claude Models on Google Cloud (Anthropic managed). The offering is purchased and billed through Google Cloud Marketplace, and its usage counts toward the commitment in the same way that other Marketplace purchases count. Anthropic runs the API, while the charges land on the Google Cloud bill.